**First step of `quote-build`: finding the plant setup**

The `quote-build` skill in Claude for Manufacturing begins by locating the plant setup. Claude runs a shared script from the task's own folder and never uses `cd` to move into the plugin:

```
python3 -I <this skill's folder>/../../shared/scripts/plant_setup.py find
```

It then does the `setup_page_first` step, reads the plant profile at `profile_path`, and reads any rate at `rates_path`.